**Troubleshooting: repeated text and unanswered tool calls after a refusal**

These entries cover Resumable Messages, a beta feature of the Claude API (header `resumption-2026-10-08`). They apply whenever an `assistant` message contains a `fallback` block, the marker that another model took over a refused turn. It makes no difference whether you retried on another model with the resumption token or the request used server-side fallback.

**Symptom: the user sees the same passage begin twice.**
The model that took over could not see that passage. Refused text is visible to it only if a tool result follows the text, so it wrote the passage from the start. Hide the first version in your interface. Don't delete it from `messages`, which must still contain it.

**Symptom: the second model builds on some early text but ignores later text.**
Check where the last tool result falls. Text from the refused output that comes before a tool result is passed on to the new model. Text with no tool result after it is not.

**Symptom: a tool call ahead of the `fallback` block never got a result.**
This is expected. Within a single `assistant` message, the API skips each call that lacks a result and precedes a `fallback` block. Both conditions matter: the call has no result, and the `fallback` block comes later in the same message. Your application shouldn't run that call to fill the gap. For instance, if the refusing model asked for a file lookup just before the handover and no result was ever produced, leave the lookup unexecuted.